Totals that drop at the start of a new month are expected when reviewing an organization's Claude Code activity, because the figures count only the calendar month in progress and start over as each month begins. Trends can still be tracked through the historical visualization, which breaks the data down day by day. This monthly reset is how usage metrics work in Claude Code usage analytics.